**Can I cap monthly spend below what our tier allows on Claude Platform on AWS, maybe per workspace?**

Yes, if you have the Claude Console's Admin role. You can set monthly spend limits under your usage tier's spend cap, expressed in US dollars at list prices. Go to `platform.claude.com/spending/spend-limits`.

- For the whole organization, look under **Organization limit** and click **Set limit** or **Adjust limit** beside **Monthly spend limit**.
- For one workspace, choose it from the dropdown menu under **Workspace limits**, then click **Set limit** or **Adjust limit** beside **Monthly spend limit**.

Add an email recipient beforehand, since a limit requires at least one.